**A cluster-wide DNS allowance also covers agent sandboxes**

Letting every pod in a Kubernetes cluster use cluster DNS includes the pods where self-hosted Claude Managed Agents run shell and file tools. Those sandboxes can then move data out through DNS lookups. If you chose the `closed` or `gateway` egress mode to restrict sandbox traffic, review your network policies for such a blanket grant and narrow each one you find. The pods to leave out are those labeled `anthropic.com/role: sandbox`.